**System-role content partway through a Managed Agents session on Amazon Bedrock**

When system-role text enters a session after the conversation has started, it becomes a turn with `role: "system"`. Such content is limited to text blocks (`type: "text"`), and an empty `text` is not allowed because the minimum length is 1. A missing `processed_at` timestamp means the message is still queued. In the beta List Events response on Amazon Bedrock, these messages appear as events of type `system.message`, which this request filters for:

```
GET /anthropic/v1/sessions/{session_id}/events?types[]=system.message
```